**Q: Install commands for Binder Gauntlet?**

Run two commands inside Claude Code. The first adds Anthropic's life sciences marketplace, and the second installs the skill from it:

```
/plugin marketplace add anthropics/life-sciences
/plugin install binder-gauntlet@life-sciences
```

Installing the skill is only part of the setup. To run a Binder Gauntlet design, which produces and checks de novo miniprotein binders, Claude Code has to be on a machine with a GPU, and the open-source design tools must already be installed. The plugin ID to remember is `binder-gauntlet@life-sciences`.